Tenant research, valuation model building and analysis error validation were the core workflows of a $100M real estate transaction analysis that fell from 10+ hours to 1 hour, according to a headline figure in an Anthropic case study. In its outcomes, the same study says a real estate investor's deal-specific task, pairing automated model building with web-based company research, went from 10 hours to 1 hour, or 10x faster. The tool involved was Crunched, an AI Excel analyst built on Claude.